**Worked example: a Claude Duet task meets a sign-in page**

Suppose a user has connected 1Password to Claude Duet through the 1Password connector, a Claude marketplace listing, and has handed Claude Duet a task on a website where the user has an account.

Partway through, the task reaches the site's sign-in page. At this point Claude Duet can request a login from 1Password.

The request now waits on the user, because each one has to be approved. In 1Password, the user sees the site that Claude Duet wants to sign in to and decides what happens next.

If the user approves, they choose which login Claude Duet is allowed to use. 1Password then enters that login straight into the page. The connector's marketplace listing says that, as a result, Claude Duet can't see the password. With the sign-in page behind it, Claude Duet keeps going with the task.

If the user would rather not allow the sign-in, they deny the request in 1Password.

One limit applies to the whole example: some sites aren't supported by the connector. The sequence of request, approval and direct fill described here assumes that the site in the task is one of those that the 1Password connector supports.